**Can I name the Safety Case response after our internal ticket number, as long as the JSON has the right `case_id`?**

No. In Enterprise Frontier Safeguards (beta), the response file is your team's answer to a Safety Case, which is Anthropic's request to investigate a set of messages. Its file name has to be the Safety Case's own `id`, which starts with `rvc_`, and that ID must match the `case_id` field inside the file. The location depends on who hosts your Case bucket:

```text
Amazon S3:             review-responses/<case_id>.json
Google Cloud Storage:  <organization ID>/review-responses/<case_id>.json
```

On Amazon S3, a file containing `"case_id": "rvc_01Hq3Zt8KpWv5NcR2yLbXs7D"` therefore belongs at `review-responses/rvc_01Hq3Zt8KpWv5NcR2yLbXs7D.json`. On Google Cloud Storage, the leading folder is your Anthropic organization ID.